**What `tool_use_rewritten` points to**

`tool_use_rewritten` points at the `input` of a tool call that Claude made earlier: the client re-encoded or normalized it before replaying it. The Claude API reports the pattern with kind `blocks_modified` as part of preserved thinking, which checks that the conversation before a replayed `thinking` block is unchanged. Input normalizers and `to_dict` calls on tool calls are the usual suspects. Echo `tool_use.input` exactly as received, and normalize only a copy used for execution. In Python, where `normalize` is the application's own function:

```python
import copy

args = normalize(copy.deepcopy(block["input"]))  # block itself is replayed untouched
```